In the audit log export that Claude Enterprise owners download in claude.ai, `org_user_trusted_devices_revoked` stands for a member being signed out everywhere. The Admin API's sign-out request, which is in beta, records this event, and so does the **Sign out everywhere** action on the Members page. The audit log takes only sign-outs that completed. A request that stops partway leaves no entry there.